Setting up a Claude for Teachers organization for a US K-12 school or district requires four things from the administrator:

- a school or district email address
- a document showing their role, such as an employee ID
- access to the domain's DNS records
- access to the identity provider

DNS access is used to verify the email domain, and the identity provider is connected for SSO (single sign-on).